The end-customer application path for zero data retention (ZDR) on Claude Platform, in which a vendor's customers apply to Anthropic directly for ZDR on Covered Models, has six steps. The vendor does steps 1 and 2 once: separating traffic and accepting the Platform Zero Data Retention terms. Steps 3–6 repeat for each end customer: creating a user profile, sending the enrollment link, checking for approval and moving the traffic.